**Worked example: tracing a checkout problem with the Sazabi connector**

Sazabi is an observability and security platform, and its connector, listed in the Claude marketplace, lets Claude work directly with a user's production data. This example follows an engineer who learns that a checkout flow misbehaved overnight and uses the connector's listed capabilities in turn.

**Step 1: Ask about the logs.** The connector accepts questions about logs in plain English. The engineer types the question that Sazabi's listing offers as its own example: "why did checkout errors spike last night?"

**Step 2: Check for a known issue.** Claude can look up open issues and incidents through the connector, together with their root-cause analysis, which is the explanation of what lies behind a failure. The engineer asks Claude whether any open issue or incident concerns checkout.

**Step 3: Look around the account.** To see what data is available, the engineer asks Claude to explore the Sazabi projects, dashboards and connected data sources. The connector supports browsing all three.

**Step 4: Move to the fix.** Once the work turns to code, the connector can pull production context into a coding session. Claude can then fix the bug with the real errors and stack traces in hand. A stack trace is the list of function calls that were active when an error occurred.